**Q: Quick check from someone who has built plenty of these by hand: for fsi-strip-profile, market data can come from Bloomberg, but consensus estimates are FactSet or CapIQ. Correct?**

Correct. The fsi-strip-profile skill in Anthropic's investment-banking plugin (repository anthropics/financial-services) names Bloomberg, FactSet and CapIQ for market data: price, shares, market cap, net debt, enterprise value (EV) and ownership. For estimates it names only FactSet/CapIQ consensus, used for next-twelve-months (NTM) revenue, EBITDA and EPS. Bloomberg appears on the market data list and not on the estimates list.